**Prerequisites for Set up programmatic access**

**Set up programmatic access**, a toggle in the Claude Console's create flow for MCP tunnels (research preview on Claude Platform), lets your in-network tunnel stack provision its own credentials through Workload Identity Federation. Enabling it needs:

- An OIDC issuer registered for the identity provider whose tokens the stack presents, such as a Kubernetes cluster, AWS IAM, Google Cloud, or GitHub Actions.
- A federation rule carrying the `workspace:manage_tunnels` scope.
- That rule's service account added to the workspace the tunnel belongs to.